**Q: I multiplied the toolset overhead by our number of requests, and the real browser use bill is much higher. What did I leave out?**

You left out the tool results. The definition overhead of Claude's computer use and browser use tools is only the fixed part; what the tools send back to Claude consumes tokens as well.

Images are one source. Screenshots and zoom images returned in tool results are billed as image input, for both computer use and browser use. Non-image results are the other. In browser use, those include text such as accessibility trees, page text, and console or network entries. In computer use, tool execution results returned to Claude count too. Add these to the roughly 6,600 tokens that `browser_toolset_20260801` costs to declare with default members.